**Never heard of this thinking check until today. Where's the official write-up I should read first?**

Look in the guide to migrating to Claude Fable 5.1 from Claude Fable 5, under Breaking change 3. That entry is the published explanation of preserved thinking, the Claude API rule that a replayed `thinking` block stays valid only if the conversation before it matches its `signature`. It lays out the three-step check and gives the append-only form of each edit. Although it sits in the Claude Fable 5.1 guide, the check also applies today to Claude Fable 5.2, Claude Mythos 5.2, Claude Mythos 5.1, Opus 5.5+, Sonnet 5.5+ and Claude Haiku 5.5. Read it before running `/claude-api preserved-thinking-migration` if the check is new to you.